**Why can't I find the `fallbacks` example in the Anthropic Rust SDK?**

*A colleague told me all the Anthropic SDK repos ship the same refusal-fallback samples. I've been digging through `anthropic-sdk-rust` and see nothing. Am I on the wrong path?*

Your path is right, and your colleague's claim has one exception, which is Rust. The repository at `https://github.com/anthropics/anthropic-sdk-rust` does ship runnable programs under `examples/`, but the refusal-fallback / `fallbacks` examples are not among them. Those samples, which cover client-side middleware registration, fallback state and the server-side `fallbacks` parameter, are in the other SDK repositories: Python, TypeScript, Java, Go, Ruby, C# and PHP. The Rust `examples/` directory remains useful for exact Rust syntax on the topics that it does cover.